Finding a time when several attendees are all free, booking it as a recurring meeting, and later changing the attendee list or deleting the event can all happen in a Claude chat. So can answering an invitation as accepted, declined, or tentative, and looking at a shared calendar, provided the user already has access to it. Claude asks for explicit approval of actions by default outside Auto mode. These abilities come from the Google Calendar connector, one of Claude's Google Workspace connectors.